**Q: When I chat with Claude Sonnet 5 on claude.ai, I assume there's some hidden setup text behind it. That's kept secret, right?**

It isn't secret. The setup text you mean is called a system prompt, and the one that Claude Sonnet 5 uses on claude.ai and in the Claude apps is published openly. You can read it in the Claude Platform release notes, on a page dedicated to this model:

https://platform.claude.com/docs/en/release-notes/system-prompts/claude-sonnet-5

Check the scope before you rely on it. The page shows the prompt for two surfaces, claude.ai and the Claude apps, and for one model version, Claude Sonnet 5 (model ID `claude-sonnet-5`). Claude Sonnet 5 is a legacy model, and Claude Sonnet 5.6 is the current Sonnet.